The security policy of the anthropics/anthropic-cli GitHub repository, kept in its SECURITY.md file, covers `ant`, the official command-line interface (CLI) for the Claude Platform. It identifies Anthropic as the maintainer of the software. The policy calls the security of Anthropic's systems and user data the company's "top priority", and it expresses appreciation for security researchers acting in good faith to identify and report potential vulnerabilities.